Claude Fable 5.2 is rated Moderate for comparative latency among current Claude models, and some applications need its answers sooner. For requests sent through the Messages API, Claude Platform has an option that makes `claude-fable-5-2` produce output more quickly in return for premium pricing. That option is named fast mode, and it suits cases where quicker output justifies the higher price.